**How strictly does `anthropic-java` stick to semantic versioning?**

*I'm drafting our team's dependency upgrade policy and need an accurate sentence about the Anthropic Java SDK.*

A fair sentence would be: "generally follows SemVer, with two exceptions." Under strict SemVer (semantic versioning), backward-incompatible changes wait for a major version. The Anthropic Java SDK usually works that way, but it may release these two kinds of incompatible change in a minor version:

1. Changes to library internals, meaning code that is technically public but was neither intended nor documented for external use.
2. Changes that aren't expected to impact the vast majority of users in practice.

Your policy therefore shouldn't describe minor releases of this SDK as always compatible. Code that depends on undocumented internals is directly exposed to the first exception.